**Bringing current information from another service to Claude**

If the goal is for Claude to work with up-to-date information held in an outside service, such as a team's issue tracker, a custom skill alone will not achieve it, because a skill has no means of reaching that service. What a skill's instructions can do is describe how Claude should work with the connection. The piece that actually supplies the live data is an MCP connector.